**We moved from Claude Haiku 4.5 to Claude Haiku 5.5. Does the thinking default still break advisor caching?**

*An old code comment of ours says Haiku drops earlier thinking and ruins the cache.*

That comment describes Haiku models through Claude Haiku 4.5. Claude Haiku 5.5 keeps all thinking turns by default, as do Claude Opus 4.5 and later Opus models, Claude Sonnet 4.6 and later Sonnet models, and Claude Fable and Claude Mythos models.

With no explicit `clear_thinking` setting, these models avoid the misses in advisor-side caching, the layer enabled by `caching` on the advisor tool (beta, Messages API). The risk returns if you configure `clear_thinking` with a `keep` value other than `"all"`, which shifts the advisor's quoted transcript each turn. That raises cost without affecting advice quality.